When a real estate agency moves branches, its consultant Yusuf has to attach new phone numbers to an automated answering line and detach the old ones, sometimes one at a time and sometimes all together. In Zoom Phone that line is an auto receptionist, and he asks whether removing one number and removing all of them take different permissions.

They take the same one. The granular scopes reference in the Zoom plugin for Claude (anthropics/knowledge-work-plugins) puts these endpoints under the `auto_receptionist_number` resource. "Unassign a phone number" and "Unassign all phone numbers" both list:

```
phone:delete:auto_receptionist_number:admin
phone:delete:auto_receptionist_number:master
```

"Assign phone numbers" uses the `write` action instead: `phone:write:auto_receptionist_number:admin` or `phone:write:auto_receptionist_number:master`. Yusuf's three operations therefore map to one write scope and one delete scope.